**Our sync script recreates Claude API user profiles every week. Problem?**

*New to this. It seemed simpler than tracking IDs, and some of these customers get zero data retention.*

Yes, change that script. An end customer's user profile is supposed to stay the same over time. When a replacement is really needed, the limit is no more than once in any 30-day period, which a weekly rebuild exceeds. Sequence matters too: mark the new user profile as eligible for zero data retention (ZDR) before you send its ID on requests. Marking means setting `efs_edc_20261119` in `policy_attestations` through `POST /v1/user_profiles/{id}` with the `platform-efs-attestation-2026-11-05` beta. Store each customer's `uprof_` ID and keep using it, and never reuse one customer's profile for someone else.